Mei-Ling is a tech lead who has been asked to approve moving her team's feature switches from Statsig to Spotify Confidence. She is uneasy about any tool that rewrites code in one pass, and she wants to see what will change before anything does.

The Confidence plugin for Claude Code structures its migrations with review in mind. Each feature flag migration follows a three-step workflow:

1. Plan flags.
2. Plan code changes.
3. Execute.

Two of the three steps are planning, and execution comes last, so the user can review every step before committing. Mei-Ling can read the plan for the flags, then the plan for the code, before the migration is carried out. Her team begins with `/confidence:migrate-statsig`. The same sequence applies to the plugin's migrations from PostHog, Eppo and Optimizely.